# Decision Guide: Change It, Flag It or Ask

Anthropic's deck-refresh skill, part of the pitch-agent plugin in the anthropics/financial-services repository, separates what Claude may change in a presentation from what the user must decide. A "mapping" below means the user's pairing of old values with new ones, and a "derived number" is one computed from another figure.

**Revenue is moving, and the deck contains growth rates or share percentages.** Ask in Phase 1, while gathering the data, whether these should be recalculated or left alone. The skill regards this as the user's judgment call, so no derived number is recalculated unless the user asks.

**A figure looks derived but is absent from the mapping.** Put it in the FLAGGED part of the change plan. If `$485M → $512M` is being applied and `+15% YoY` sits beside it, the growth rate is probably wrong now. Quietly correcting it and quietly ignoring it are both ruled out.

**The slide's narrative conflicts with the new numbers.** Flag it without rewriting. A line saying that margins compressed, on a slide where margins have now gone up, is brought to the user's attention.

**The mapping and the deck use different unit styles.** Follow the deck. Where the slides use `$MM` and the mapping says `$M`, the new value is written with `$MM`.

**The change list is complete.** Stop before editing. Because the update is destructive to a deck that someone spent time on, Phase 3 requires the full list to be shown in a scannable format. Claude then calls `ask_user_question` and lets the user pick among proceeding as shown, proceeding while skipping the flagged items, and revising the mapping first.